The value of a request header registered on an Anthropic OpenTelemetry destination cannot be read back: values can be written but are never returned. What a Terraform configuration can see is which headers exist. The Anthropic provider's `anthropic_beta_telemetry_destination` data source reports this as a list of strings in its `header_names` attribute, so a configuration can confirm that a header is registered without learning what it is set to.